**Handing off a bug without opening a browser**

Fatima spots a login bug while she is busy with a different feature. Her habit is to jot such bugs on a sticky note and hope she returns to them. She would rather assign the fix from the terminal she is already in.

The Claude Code CLI's `--cloud` flag does this. Given a task description, it creates a new cloud session on claude.ai for the current repository:

```bash
claude --cloud "Fix the authentication bug in src/auth/login.ts"
```

The flag acts differently when combined with `-p` and a session ID or claude.ai/code URL. In that form it queues a message into that existing session instead of creating one:

```bash
claude -p "your message" --cloud <session-id>
```

`--cloud` requires a claude.ai account and isn't available when Claude Code is configured for Amazon Bedrock or another third-party provider.